After answering a round of design questions, a startup founder asks Claude what happens next. Phase 5 of the `build-mcp-server` skill in the mcp-server-dev plugin begins once four decisions are settled: deployment model, tool pattern, framework and auth. Claude is then told to do one thing. A remote HTTP MCP server with no UI is scaffolded inline, using `references/remote-http-scaffold.md` for portability or `references/deploy-cloudflare-workers.md` for the fastest deploy. A server with in-chat widgets goes to the `build-mcp-app` skill, and a local server bundled with its runtime (MCPB) goes to `build-mcpb`. A local stdio prototype is scaffolded inline, with the MCPB upgrade path flagged. When handing off, Claude restates the design brief in one paragraph so the next skill doesn't ask the founder the same questions again.